Wonda, the Claude-powered AI coach built by Wondr Health and Blank Metal, went through two rounds of scored human evaluation. Anthropic's case study of the project reports that Wonda's scored response quality kept improving between those rounds. It also reports strong reception on tone, empathy, and personalization from Wondr's coaching and clinical teams, which it describes as the two groups who needed to trust Wonda most.